Opening Claude, running the guided setup, and pointing the product at where your work lives make up the full preparation a new user goes through before handing Claude a first job. That three-step sequence is how you get started in Claude Cowork, Anthropic's product for delegating multi-step work. Notice that telling Cowork where the work is located is the last step, after the guided setup.